Marisa runs a small bike-rental business, and its bookings live in a Firestore database that a contractor set up last year. She wants to know whether Claude can work with that data directly, so that she can stop pasting records into a chat by hand.

The Claude plugin marketplace on claude.com has an entry for this, a plugin called Firestore Native. Its listing describes it in one sentence: "Connect and interact with Firestore databases, collections, and documents." That covers what Marisa asked about, since the plugin reaches the database itself along with the collections and documents in it. The listing is also marked "Anthropic verified."

To get it, Marisa looks up Firestore Native in the marketplace or goes straight to its page at https://claude.com/marketplace/plugins/firestore-native, where the install option appears.